A database administrator is asked to supply Postgres for Claude apps gateway, which keeps session state for Claude Code sign-ins there. His test gateway on Cloud Run can't reach the instance, and he is tempted to give the database a public address.

The Google Cloud example deployment keeps it private. It creates the Cloud SQL for PostgreSQL instance on a VPC via Private Services Access, a one-time setup per VPC, so the instance has no public IP:

```bash
gcloud sql instances create claude-gateway-db \
  --database-version=POSTGRES_16 --edition=enterprise --tier=db-g1-small --region="$REGION" \
  --network="projects/${PROJECT_ID}/global/networks/${VPC}" --no-assign-ip
```

After he creates the `claude_gateway` database and the `gateway` user, the connection URL has this form:

```
postgres://gateway:<password>@<private-ip>:5432/claude_gateway?sslmode=require
```

What his test lacked was the network path: the Cloud Run or GKE runtime must be on that VPC or routed into it.